**The `model` field: moving a managed agent to a new Claude model**

`model` (`Model` in C# and Go) on the agent definition is the field to update when a Claude Managed Agents (beta) agent moves to a new Claude model. The change applies to the next session you create, apart from certain cases that keep the old model. You leave `max_tokens`, `thinking` and the conversation history alone, since Managed Agents manages them. This Python update of a retrieved `agent` includes settings you would adjust to your own choices:

```python
updated_agent = client.beta.agents.update(
    agent.id,
    version=agent.version,
    model={
        "id": "claude-opus-5-6",
        "effort": "medium",
        "inference_geo": "us",
    },
)
```